A colleague pastes an identifier into the support channel and writes, "Can you look at this one?" Tomasz, who maintains internal tools for a veterinary clinic chain, wants the record for that single execution of their Managed Agents deployment and has no use for the others.

Get Deployment Run is the endpoint in the Claude API beta that retrieves one deployment run. The request is a GET, and the run's ID goes at the end of the path:

```
GET /v1/deployment_runs/{deployment_run_id}
```

Tomasz replaces `{deployment_run_id}` with the identifier his colleague sent. The ID segment is the difference between this call and List Deployment Runs, which is `GET /v1/deployment_runs` with nothing after it. Since he already knows which run matters, the path with the ID is the one that fits.